A revocation request can end a whole sign-in connection, the link that signing in with Claude (a Beta Service) creates between a person and an app when a sign-in includes `offline_access`. Put the connection's newest refresh token, or the access token that came with it, in the `token` parameter. The connection ends together with all of its access and refresh tokens. A token that predates the person's latest sign-in with `offline_access` doesn't end the connection.